Refreshing the token didn't help. A developer on a pet-adoption matching site hit 401 errors while managing his Claude Console organization, reran the command that loads his admin token into the shell, and the next request came back 401 as well.

For an `org:admin` token kept in `ANTHROPIC_AUTH_TOKEN`, re-exporting is step one of two. When it doesn't clear the errors, he signs in again using the identical `ant auth login` command from the start of the session, then exports once more. He originally used `--admin`, so he runs:

```bash
ant auth login --profile admin --admin
export ANTHROPIC_AUTH_TOKEN=$(ant auth print-credentials \
  --profile admin --access-token)
```

Someone who first signed in with `--scope "org:admin"` repeats that version instead. The export after the login matters, because the SDK and the `ant` CLI send whatever token that shell's variable holds.